**Pre-creation checklist: an agent destined for scheduling on Claude Platform on AWS**

Work through this list before creating a Claude Managed Agents agent that a scheduled deployment (beta) will run on a cron schedule. One choice cannot be added afterward, so checking first saves making the agent twice.

☐ **The agent's model is supported.** Scheduled deployments work with `claude-haiku-4-5-20251001` and `claude-haiku-5-5`; with `claude-sonnet-4-6`, `claude-sonnet-5`, `claude-sonnet-5-5` and `claude-sonnet-5-6`; with `claude-opus-4-5-20251101`, `claude-opus-4-6`, `claude-opus-4-7`, `claude-opus-4-8`, `claude-opus-5`, `claude-opus-5-5` and `claude-opus-5-6`; with `claude-fable-5`, `claude-fable-5-1` and `claude-fable-5-2`; and with `claude-mythos-preview`, `claude-mythos-5`, `claude-mythos-5-1` and `claude-mythos-5-2`.

☐ **An IAM role exists in the same AWS account.** Every run creates its session as that role.

☐ **The role is allowed its three actions.** They are `sts:GetWebIdentityToken`, `sts:TagGetWebIdentityToken` and `aws-external-anthropic:CreateSession`.

☐ **The role trusts the service.** Its trust policy lets `aws-external-anthropic.amazonaws.com` call `sts:AssumeRole` and `sts:SetSourceIdentity`.

☐ **Whoever sets the role holds `iam:PassRole` on it.** This permission belongs to the calling IAM principal. It has to be granted separately, because no managed policy provides it.

☐ **The agent is created with `execution_identity`.** The value has this form:

```json
{"type": "aws_role", "role_arn": "arn:aws:iam::123456789012:role/example-role"}
```

Agent creation is the only opportunity to set the role, and the Claude Console does not support setting it. If the field is missing, the later attempt to create a deployment fails with a 400 error. The remedy is a new agent that includes the role.